The most that an organization's Claude API usage can cost in one month is capped, and the cap belongs to the organization's usage tier (the level into which API limits are organized). This monthly cost ceiling is named the spend limit. A developer asking about monthly cost, as opposed to per-minute throughput, is asking about this limit.